**Q: People keep mentioning MCP and I'm a bit lost. Will the Claude course for Amazon Bedrock explain it, and would I build anything or only hear about it?**

MCP stands for Model Context Protocol, and Claude Academy's "Claude with Amazon Bedrock" course gives it a 12-lesson module under that full name. The module presents MCP as the protocol for building modular AI applications. It is practical in scope: you define custom tools and resources, implement both MCP servers and MCP clients, and handle the full integration lifecycle. The course's learning outcomes also include implementing MCP to define tools, resources and prompts in client applications.